Reusing the issuer URL as a client ID isn't allowed when a Keycloak realm is prepared for workload authorization grants from self-hosted Claude Managed Agents. The administrator picks a different ID, enables **Client authentication**, and leaves no flow on except **JWT Authorization Grant**. The deployment's identity provider is allowed, the **Keys** tab gets the key set in **JSON Web Key Set** form, and the **Credentials** tab is switched to **Signed JWT**. These settings define the deployment's client.